**Exempting a single server while the rest stay deferred**

You may want one MCP server's tools in Claude's context from the start while Claude Code keeps loading the other servers' tools on demand through tool search. The exemption is written per server, so it affects only the entry that carries it. For an HTTP server at `https://mcp.example.com/mcp`, put `"alwaysLoad": true` in its entry under `mcpServers` in `.mcp.json`:

```json
{
  "mcpServers": {
    "core-tools": {
      "type": "http",
      "url": "https://mcp.example.com/mcp",
      "alwaysLoad": true
    }
  }
}
```